**Changing a Workspace's data storage and human review settings**

Three settings of a Claude API Workspace are updated together or one at a time: whether Anthropic's human review applies (`human_review`), where data retained by Anthropic's safeguards systems goes (`safeguards_storage`), and where transcript copies go (`transcripts_storage`). To keep a setting as it is, leave it out; sending null isn't allowed for these members or for their parent object. The request needs this beta header:

```
anthropic-beta: efs-2026-10-01
```

The parent object is `inference_data_privacy`, a body parameter of the beta Update Workspace method, `POST /v1/organizations/workspaces/{workspace_id}`.